A product manager who runs workshops on Zoom's shared drawing boards asks Claude to pull up the boards from last week's planning session. Her request concerns whiteboards alone and has nothing to do with Zoom's other MCP tools, so Claude needs guidance aimed at that one server.

The partner-built Zoom plugin in the GitHub repository anthropics/knowledge-work-plugins includes such a skill, named `zoom-mcp/whiteboard`. It covers the plugin's bundled Zoom Whiteboard MCP connector: authentication, endpoints, ID mapping, and tool workflows such as `list_whiteboards` and `get_a_whiteboard`. Its description says to prefer it when a request is specifically about Whiteboard MCP rather than general Zoom MCP.

The skill's front matter sets `user-invocable: false`. Its listed triggers include phrases such as "list zoom whiteboards", "whiteboard mcp" and "zoom wb/db".